# Following a pull request from CI to archive in Claude Code Desktop

A session in the Code tab of the Claude Desktop app keeps track of a pull request after it is opened. The pull request is listed in the **Changes** card of the session details panel, the group of cards beside the chat, together with the status of its CI checks. This monitoring depends on the GitHub CLI, `gh`, which must be installed and authenticated on your machine.

The **⋯** menu next to the pull request's title holds two options, **Auto-fix** and **Merge when ready**. In the earlier Code tab layout, the entry point is the **CI** item on the session's status bar, which you click once the session has a pull request.

**Auto-fix** hands failing checks to Claude. Local, SSH, and WSL sessions extend it to new review comments, under two conditions: someone other than you wrote the comment, and that author is either a GitHub App or has push access to the repository.

**Merge when ready** leaves the merge to GitHub by enabling GitHub's auto-merge for the pull request. From a local, SSH, or WSL session, Desktop asks for a squash merge, except when the repository disallows squash merging or the base branch uses a merge queue. The option doesn't turn on in a repository that disallows auto-merge, so auto-merge has to be enabled in the GitHub repository settings first. SSH and WSL sessions can turn it on for pull requests on github.com that list your account as the author.

The session itself can be archived automatically when the pull request merges or closes. That behavior, called auto-archive, is turned on in **Settings > Code** or **Settings > Claude Code**.